**Q: What does the 6 refer to in `messages.6.output_config: Extra inputs are not permitted`?**

It's the index, within `messages`, of the `system` message that carries your effort change. The general form of this 400 error is `messages.N.output_config: Extra inputs are not permitted`, and on a per-message effort request it tells you that the beta header is absent. Per-message effort is in beta, so send `mid-conversation-output-config-2026-07-01` as a beta header. In the Python SDK, pass this to `client.beta.messages.create`:

```python
betas=["mid-conversation-output-config-2026-07-01"]
```

The Amazon Bedrock InvokeModel API (`bedrock-runtime`) works differently: put the same value in the `anthropic_beta` array of the request body rather than in a header.